Hana, a developer-experience manager, wonders why nobody on her team ever sees Claude Code ask them to rate a session. She searched their configuration for `CLAUDE_CODE_DISABLE_FEEDBACK_SURVEY`, the variable that switches the question off, and found nothing.

Other variables have the same effect. Claude Code's "How is Claude doing?" session quality surveys are also disabled when `DISABLE_TELEMETRY`, `DO_NOT_TRACK`, or `CLAUDE_CODE_DISABLE_NONESSENTIAL_TRAFFIC` is set. Hana can check each one by printing it in the shell that launches `claude`:

```bash
echo $DISABLE_TELEMETRY
echo $DO_NOT_TRACK
echo $CLAUDE_CODE_DISABLE_NONESSENTIAL_TRAFFIC
```

She should also look under the `env` key of any `settings.json` file, since variables can be set there. If one of the three is present, the surveys stay off unless `CLAUDE_CODE_ENABLE_FEEDBACK_SURVEY_FOR_OTEL` opts back in.